A technical writer wants Claude Code's sandboxed commands to leave a project's `output` folder untouched. He puts `./output` in his personal `~/.claude/settings.json`, and the project folder remains writable.

The entry points somewhere else. Paths in Claude Code's `sandbox.filesystem` lists and in `credentials.files` resolve by prefix. A leading `/`, or `//`, is absolute from the filesystem root, so `/tmp/build` stays `/tmp/build`. A leading `~/` is relative to the home directory, so `~/.kube` becomes `$HOME/.kube`. A leading `./`, or no prefix at all, is relative to the project root in project settings but to `~/.claude` in user settings. He moves the entry into the project's `.claude/settings.json`, where `./output` resolves to `<project-root>/output`:

```json
{
  "sandbox": {
    "filesystem": {
      "denyWrite": ["./output"]
    }
  }
}
```